**Q: How does the claude-md-improver skill score a CLAUDE.md file? What are the categories?**

It uses a 100-point rubric with six criteria. The skill belongs to the CLAUDE.md Management plugin, found at `plugins/claude-md-management` in the anthropics/claude-plugins-official GitHub repository, and it audits CLAUDE.md files against the current state of the codebase. Its `quality-criteria.md` reference file sets the weights:

| Criterion | Points |
|---|---|
| Commands/Workflows | 20 |
| Architecture Clarity | 20 |
| Non-Obvious Patterns | 15 |
| Conciseness | 15 |
| Currency | 15 |
| Actionability | 15 |

Commands/Workflows and Architecture Clarity weigh the most, at 40 points together. The other four criteria account for the remaining 60 points.